**Q: Our default branch is protected, but we often open pull requests against unprotected feature branches. Which `REVIEW.md` does Code Review use for those?**

It uses the default branch's copy. When the default branch is protected, Claude Code's Code Review reads `REVIEW.md` (the review-only instructions) from that branch in two cases: the pull request targets the default branch, or it targets a branch that no ruleset protects. Your feature branches are the second case.

The review reads the root `REVIEW.md`, the files it includes with `@` lines, and most subdirectory `REVIEW.md` files. It skips subdirectory files in or below certain directory names, such as `tests` or `fixtures`. Edits to `REVIEW.md` on the feature branch won't apply until they're merged into the default branch.